**Which Ruby SDK version is needed to call Managed Agents?**

A Ruby application that needs to work with Claude Managed Agents through Anthropic's SDK has to be on anthropic-sdk-ruby 1.31.0 or a later version. The release dated 2026-04-08 was the one that introduced API support for the product. A project pinned to 1.30.0 (2026-04-07) or anything older predates that support and would need an upgrade first.